**Trimming the start of scripted runs**

A build engineer calls Claude Code from a shell script many times a day. He is interested in anything that delays the first reply, and in any side requests that a run makes without his asking.

Two items in Claude Code 2.1.277 concern him. The first is session start-up for SDK and headless (`-p`) use: the first turn no longer waits on the per-directory CLAUDE.md lookup. His scripted runs are headless, so they qualify.

The second is a removal with a narrower scope. The background Haiku auto-title request was removed from `claude -p` runs launched outside an SDK or IDE. His script launches `claude -p` straight from the shell, which meets that condition, so on 2.1.277 or later those runs do not make the request.